Jo, a touring sound engineer, left her iPhone in a taxi in Nashville. It held the Claude app and the passkey she used to approve Claude's sign-ins to equipment rental sites. She plans to set things up again on her Mac and forget about the phone.

One more step is needed. With Claude's saved logins (beta, rolling out gradually on Pro, Max, and Ultra plans in the US), a lost device may still be able to use the logins she stored. Jo should go to Settings > Account and log that device out.

The missing passkey is a separate matter. She checks her other devices for it first. If it's gone, "Start over" on the sign-in card or in her saved logins deletes the logins locked with it, which can't be undone and doesn't affect her accounts on those sites.